**We're thinking of a chat command that lets any engineer type "boost me" and get a higher Claude Enterprise cap for emergencies. Any check we should put in front of it?**

Yes, tie it to your incident management system. A temporary raise is meant to give a responder room to work while an incident is open, so the raise should depend on that system's state. One workable rule is to require a live incident ID and confirm that the requesting member is assigned to that incident. Only then does your tool call `POST /v1/organizations/spend_limits` in the Spend Limits API, using an Enterprise Admin API key with the `write:spend_limits` scope.

The same system supplies the end point. Record the member's cap before raising it, and roll the change back once the incident is marked closed.